A translator who works between Japanese and English is compiling notes on a developer event and needs to confirm who was scheduled to talk about turning desktop activity into agent specifications, on which stage, and in what language. The Code with Claude agenda listed the session under the title "The last mile is the spec." It named two speakers, Hitoshi Tsuyuki and Sumiki Hori, both of Tsukumo Labs Inc. The agenda placed the session on the Founder stage from 13:15 to 13:45 and marked it as presented in Japanese. The "spec" in the title connects to the company's work, since Tsukumo Labs turns opt-in desktop traces into reviewed specs that run as Claude-powered agents. For his notes, the translator can record the title, the two names, the company, the Founder stage and Japanese as the listed language.